**Setting a 16,000-token limit for `claude-opus-5-6` on a batched request**

To run a user prompt on `claude-opus-5-6` with a token limit of 16000 inside a Claude Message Batch, Rust code needs somewhere to put those three settings. `MessageCreateParams` is not that place, because requests in the Message Batches API take a different type. In the Anthropic Rust SDK the settings go on the `BatchCreateRequestParams` builder:

```rust
let params = BatchCreateRequestParams::builder()
    .model("claude-opus-5-6")
    .messages([MessageParam::user("Summarize Hamlet")])
    .max_tokens(16000)
    .build();
```